**Q: Do I have to build my Orshot templates by hand first? I assumed Claude could only fill in designs that already exist.**

No, Claude can do the design step as well. With the Orshot connector from the Claude marketplace, Claude creates Orshot studio templates from a brief and refines them, and interactive inline previews show you the design. A template here is a design made once and reused with new data. Claude can also render any template with your data. Orshot's listing gives these examples of output: OG images (the preview images for shared links), ad creatives, certificates, invoices, carousels and reels. So the connector covers both the creation of a template and the rendering of finished files from it.